A university press is winding down its use of a manuscript-editing tool built on Claude. The tool's vendor had enrolled the press so that its safety data went to a vendor-held bucket, and the developer now needs to unwind that for this one account without disturbing the others.

Enterprise Frontier Safeguards (EFS), in beta for customer traffic, can be ended for an individual customer. "End EFS for a customer" covers three actions:

- Move the customer's traffic. EFS applies to every request in a workspace that has it on.
- Remove the mark, which the vendor set on the press's user profile after checking eligibility.
- Delete the user profile, the API record that lets Anthropic tell the press's requests apart from the vendor's and from other customers'.